**My sign-in route only accepts POST. Can I still use the Claude button?**

*The sample markup for "Sign in with Claude" is a plain link, and our framework wants a form submission.*

Yes. Claude Platform OAuth (beta) allows a submit button inside a form when the route requires a submission such as a `POST`. Replace the `<a>` element with `<button type="submit" class="claude-button">` and set the form's action to your route:

```html
<form method="post" action="/auth/claude">
  <button type="submit" class="claude-button">
    <!-- the same inline SVG logo as in the link version -->
    Sign in with Claude
  </button>
</form>
```

Logo and wording carry over unchanged, and the existing button CSS styles it. The Linked billing button works this way too. If your Content Security Policy includes `form-action`, add `https://auth.claude.com` to that directive.